**Worked example: planning a catalog tool that reads photos and spec sheets with Claude**

A furniture retailer holds 4,000 product photos and a PDF spec sheet for each product, and it wants the Claude API to draft a catalog description for every item. The plan covers four features of Claude Platform.

*Step 1: the photos.* Image input on Claude Platform is called Vision. It accepts a defined set of image formats and enforces size limits, so the team compares its photo library with the rules at `https://platform.claude.com/docs/en/build-with-claude/vision.md` before writing any code. Resolution affects the budget as well, because the token cost of an image is tied to its resolution.

*Step 2: the spec sheets.* Claude Platform takes PDF input. What it can handle and where its limits lie are documented at `https://platform.claude.com/docs/en/build-with-claude/pdf-support.md`, and the team checks its largest spec sheets against that page first.

*Step 3: storage.* The Files API lets the tool upload a file, reference it in messages, and download files. It also supports expiration through `expires_in_seconds`, which suits this job, since the retailer has no use for the uploads once the catalog is done. One older script on the team still uses `files-api-2025-04-14`, so its owner follows the documented migration steps from that version.

*Step 4: volume.* Nobody is waiting on an individual description, so the team picks batch processing. This feature has its own endpoints and its own request format. After submitting the work, the client polls for the results, which means the tool needs a polling loop in addition to its submission code.